**Mechanically, where do Access Transparency records come from? Does the Anthropic reviewer fill in a form afterwards?**

The records come from the tools themselves. Anthropic's internal tooling that can reach your organization's covered content is instrumented to emit an event on each view. When a reviewer opens covered content, which means prompts and responses from the Claude Messages API or Claude Code sessions within the feature's limits, the tool produces the event, and it reaches you as an `anthropic_access` activity in the Compliance API Activity Feed. This holds where Access Transparency is enabled, which requires an eligible customer. If it is on for only some of your workspaces, the remaining workspaces get no records.